**Client tools versus server tools in the Claude Messages API**

Who runs a tool matters when building on the beta Claude Messages API. If the calling application executes it, reading the input from a `tool_use` block and optionally replying with a `tool_result` block, it is a client tool. The other kind, a server tool, behaves in a way specific to that individual tool; web search is one example. Definitions of both kinds are supplied in the same place, the optional `tools` array in the body of a `POST /v1/messages` request.